**New entry or existing entry?**

That question decides which call to use when writing to a memory store (beta) in Claude Managed Agents. For an entry that isn't there yet, you name a location with `path`, and the create call, `POST /v1/memory_stores/{memory_store_id}/memories`, places it there. For one that is already stored, create won't replace it, since it never overwrites. You need the memory's ID, which goes to the update call, `POST /v1/memory_stores/{memory_store_id}/memories/{memory_id}`.